**Copying the unfinished call into the new conversation doesn't help**

A security-scan assistant had a scan running through async tools when its Claude API message thread reached the threshold compaction trigger (beta, `compact_20260112` edit). The developer's first idea is to start a new thread from the `compaction` block and paste the scan's turns after it. The second is to keep the whole history ahead of the block in the create request.

Neither works. A thread started from the block keeps no record of running calls, so it can't accept the scan's later results even with the call's turns added. If the block has a summary, a create request that keeps the messages before it is served but not stored as a thread. The response doesn't say so, and each continue request afterward returns a 404 error.

The working route is to send the full conversation without `thread`, still with the edit, until a later block has a summary and no running call.